**`left_click_drag`: press, drag, release in one call**

A `left_click_drag` call in `computer_toolset_20260801`, the Claude API computer use toolset, presses the button at `start_coordinate`, drags to `coordinate` and releases there.

```json
{"type": "tool_use", "id": "toolu_...", "name": "left_click_drag", "toolset_name": "computer", "input": {"start_coordinate": [200, 300], "coordinate": [600, 300]}}
```

For a drag that this action can't express, the toolset offers `left_mouse_down` and `left_mouse_up` combined with `mouse_move`. On its own, `mouse_move` relocates the cursor without clicking, which also makes it suitable for hovering.